A home cook with a gluten allergy asks Claude for meal prep ideas each week, and each week he has to state the allergy again. He would like Claude to hold on to it.

Health is one of the sensitive topics that Claude does not store in memory by default, where memory means what Claude keeps about a user between conversations. The setting that changes this is called "include sensitive topics in memory," and it is off until the user turns it on in Memory settings. With it on, Claude will remember things like a gluten allergy when suggesting recipes for weekly meal prep. Anthropic, which announced the setting on August 25, 2026, gave its reason this way: "what some consider sensitive, others may consider useful for Claude to remember." He can turn the setting off again at any time.